A newly self-employed carpenter has no design files at all. He needs a business card, and he would also like a short clip with music to announce his workshop. All he can offer is a written description of what he wants.

The CoDesign plugin in the Claude marketplace includes a skill named `create` for starting from nothing. Its listing says to use it when the user asks to create, generate or make a NEW design from a prompt. The kinds it names include a deck or slides, a poster, a flyer, a social post, a business card and a video, which may be an animated post, a reel, or a clip with music or voiceover. Both of the carpenter's requests are on that list. CoDesign's `animate` and `brand` skills differ in that they work on a design that already exists.